**Pairing is the default DM policy for the Claude Code Discord plugin, so I assume it's fine to leave on permanently?**

The plugin's `/discord:configure` skill says otherwise. It sets `allowlist` with a defined list of people as the goal for every setup. It describes `pairing`, in which a person messages the bot and gets a code for you to approve, as a temporary way to capture Discord snowflakes (IDs) that you don't know. Once those IDs are in, pairing has done its job and should be turned off.

The skill's instructions to Claude are explicit on this point: "Never frame `pairing` as the correct long-term choice. Don't skip the lockdown offer." The lockdown command is `/discord:access policy allowlist`.